The commerce agent guide from Anthropic is built around an open-source blueprint for shopping and merchant agents, and that blueprint is not bound to one way of building with Claude. It runs on Claude Managed Agents, where Anthropic hosts the agent loop, tool execution, and runtime. It also runs on the Claude Agent SDK, which provides the loop and tool execution in a process the developer operates, and on the Messages API, where the developer writes the loop.